During a code review, a security engineer asks what would happen if someone edited the chat identifier in a browser request and sent a different value.

The Chat SDK × Claude Managed Agents quickstart in anthropics/claude-quickstarts answers with a rule: "Never trust a conversation ID." In this app the conversation ID is a Managed Agents session ID, which means that the browser itself supplies a session ID. Two things make this risky. The value becomes an API path parameter, and the server's Anthropic credentials can see every session in the workspace, including sessions that belong to other agents.

For that reason the quickstart does not pass a client's ID along unchecked. Every route that touches a session goes through `ownedSession()` in `src/managed-agents.ts`, which, among other checks, confirms that the session belongs to the quickstart's own agent.